**Configuring an agent that reads code and saves a threat model**

An agent that runs `claude-opus-4-7` inside the target directory, uses the Claude Code preset prompt plus an engagement note, may use `Read`, `Write` and `Edit`, is denied `Bash`, and operates in `acceptEdits` mode is described in the Python Claude Agent SDK by one options object:

```python
ClaudeAgentOptions(
    model=MODEL_NAME,  # "claude-opus-4-7"
    cwd=str(TARGET_DIR),
    system_prompt={"type": "preset", "preset": "claude_code", "append": ENGAGEMENT_CONTEXT},
    allowed_tools=["Read", "Write", "Edit"],
    disallowed_tools=["Bash"],
    permission_mode="acceptEdits",
)
```

The Claude Cookbook vulnerability detection agent (April 22, 2026) assigns this value to `tm_options` for its threat-modeling step.